After measuring how a spreadsheet skill performs, an operations analyst wants to pull the results into her weekly report, but she doesn't know which file holds them or how it is laid out.

In the skill-creator skill from Anthropic's claude-plugins-official repository, Benchmark mode writes its output to `benchmark.json`. The path includes a timestamp: `benchmarks/<timestamp>/benchmark.json`.

The file has four top-level keys:

- `metadata` carries information about the benchmark run.
- `runs` lists the individual run results.
- `run_summary` gives statistical aggregates per configuration.
- `notes` holds freeform observations from the analyzer.

For a report, she takes the aggregate figures from `run_summary`, checks `metadata` to confirm which skill and which evals they describe, and opens `runs` when she needs the result of a single run.